How trial participants learn about adverse events, serious adverse events and study-related results, whether individually or in aggregate, is something a protocol can spell out under its own heading. The same heading holds the plans for detecting and managing incidental findings that arise from study procedures, and it is marked not applicable when a trial has nothing to enter. In FDA-Clinical-Protocol-Template.md, from the clinical-trial-protocol skill in the anthropics/healthcare repository, this is 8.3.7, Reporting Events to Participants.